**Counting web searches in Claude API usage**

How many web searches an organization's Claude API traffic performed can be read from the same report that lists its tokens, the Admin API's `usage_report/messages` endpoint, using an Admin API key (`sk-ant-admin...`). The figure is stored per result within the server tool usage object, at `server_tool_use.web_search_requests`. This Python loop adds it up over one parsed response:

```python
total_web_searches = 0
for bucket in response.get("data", []):
    for result in bucket["results"]:
        total_web_searches += result.get("server_tool_use", {}).get(
            "web_search_requests", 0
        )
```